The Concise output style in Claude Code shortens responses, but Claude still writes at full length in two cases. The first is anything you ask for: a request for an explanation or more detail gets a full answer. The second is anything you need in order to act safely: error reports, failing test output, security warnings, and confirmations for destructive actions keep their complete content.